**From a removed text block to the responsible code**

A developer knows that a Claude Opus 5.5 conversation on the Claude API lost its preserved thinking and wants to find which code rewrote the history. What helps is an itemized list, one entry per edit to content already sent. An entry such as `messages[2] (user) content[1] (text) removed` identifies a deleted text block in a user message, and `messages[0] (user) content[0] (text) changed` identifies an altered opening message. Every entry, called an attribution line, maps to one site in the harness code. The list comes from running `prefix_diff.py` on the request pair where the conversation first broke.